**Q: I'm on Windows, sometimes in WSL. I set up the Claude Code alert for when Claude needs me, but no little pop-up ever shows in the corner of my screen. What's wrong?**

Possibly nothing. On Windows, a `Notification` hook can run this PowerShell command (escape the double quotes as `\"` inside the JSON settings file):

```
powershell.exe -Command "[System.Reflection.Assembly]::LoadWithPartialName('System.Windows.Forms'); [System.Windows.Forms.MessageBox]::Show('Claude Code needs your attention', 'Claude Code')"
```

It opens a dialog box instead of a corner notification, and that dialog can open behind your terminal window, so look there. If no dialog appears, test the command directly in PowerShell first. When Claude Code runs inside WSL, `powershell.exe` must be available on your `PATH` through Windows interop.